# Questions and answers: attributing telemetry from Claude Code cloud sessions

These answers cover OpenTelemetry data exported by Claude Code cloud sessions in Anthropic-hosted environments, including Claude Tag channel sessions.

**Is extra setup needed to filter by session or organization?**
No. The standard attributes arrive on a cloud session's metrics and events by default, and they include `session.id`, `ccr.session.id` and `organization.id`. Both session attributes are controlled by `OTEL_METRICS_INCLUDE_SESSION_ID`, which defaults to true.

**Which attribute distinguishes one cloud session from another?**
Use `ccr.session.id` for grouping and filtering, not `session.id`. It holds the session's `CLAUDE_CODE_REMOTE_SESSION_ID` value, whereas `session.id` is Claude Code's own ID and is replaced by `/clear`.

**How do I label sessions with my own attribute, such as a department?**
Set `OTEL_RESOURCE_ATTRIBUTES` wherever the other `OTEL_*` variables for those sessions are set, which is either the server-managed `env` block or the environment's variables. For Claude Tag sessions it has to be the environment's variables. The value is a list of comma-separated key=value pairs:

```text
OTEL_RESOURCE_ATTRIBUTES=department=engineering
```

**Why is my attribute missing after I exported it in the setup script?**
The environment's setup script runs as its own Bash script ahead of the Claude Code launch. Anything it exports disappears when the script finishes, so Claude Code never sees the value.

**Can `user.*` attributes tell me who tagged Claude in a channel?**
They might not. Claude acts as the organization's shared identity in Claude Tag channel sessions, so attributes such as `user.account_uuid` should not be read as naming the person who made the request.